Staff at a sailing school use an assistant that lists its actions in a side panel, and one entry reads `get_weather_data`. Instructors find it cryptic, so Hannah, who built the server, considers renaming the identifier to a friendly phrase. The Model Context Protocol (MCP) 2026-07-28 schema gives her a separate place for that phrase. In a `Tool`, the definition of something a client can call, `name` is meant for programmatic or logical use and is shown to people only as a fallback. The optional `title` is the one intended for interfaces and end users, and it should be easy to understand even for someone who does not know the field's jargon. Hannah leaves `name` alone and adds a `title`:

```json
{
  "name": "get_weather_data",
  "title": "Weather Data Retriever",
  "inputSchema": {
    "type": "object",
    "properties": { "location": { "type": "string" } },
    "required": ["location"]
  }
}
```